A bootcamp instructor refreshes the Claude Code plugins on her classroom machines each morning with a small script. Most days nothing new has been published, and she wonders whether she must compare version numbers first so the script doesn't stop on an error.

No comparison is needed. When the marketplace has nothing newer, `claude plugin update` treats that as success:

```bash
claude plugin update formatter@my-marketplace
```

It prints `formatter is already at the latest version (1.0.0).` and exits `0`. There is one exception. With the plugin at its latest version, the command can retry an unfinished dependency install in the plugin's cached copy. If that retry fails, the output is `Failed to update plugin "formatter@my-marketplace"` with the reason, and the exit code is `1`. Before Claude Code v2.1.287, the command reported the latest version without retrying the install.